Five hundred product reviews need labels before a morning report, and what counts is when the last one is done. On the Claude API, such a job finishes sooner if independent tasks run at the same time and, where the task permits, each request carries several reviews. These two levers are concurrency and packing, and with them the job's time becomes bounded by rate limits. Since a packed request gives the model different input than a single-item request, compare per-item quality on an eval.